**I'm a public defender. I gather Zealous's Criminal Charge Reality Check in Claude only covers New York? Some of my clients also have immigration paperwork I struggle to parse.**

Yes, Criminal Charge Reality Check is New York only. Zealous built it for Anthropic's Claude for Legal gallery of artifacts, which are interactive tools used in Claude. It takes a criminal charge and shows defense teams the sentencing range, public data on how those cases usually end, and standard playbooks for release.

For the immigration paperwork, the same gallery has Immigration Papers Reader, built by Mobile Pathways. It turns a client's immigration paperwork into a plain-language first read of key dates and missing documents.